`com.anthropic.models.messages` holds two of the four classes used for streaming in the Anthropic Java SDK: `Message`, the final Claude reply, and `RawMessageStreamEvent`, the type of each stream event. The other two live elsewhere. `MessageAccumulator`, which builds the message from events, is in `com.anthropic.helpers`, and `StreamResponse`, which `createStreaming` returns, is in `com.anthropic.core.http`.

```java
import com.anthropic.core.http.StreamResponse;
import com.anthropic.helpers.MessageAccumulator;
import com.anthropic.models.messages.Message;
import com.anthropic.models.messages.RawMessageStreamEvent;
```